**Q: Our agent keeps keys in its context so it can reuse them later. What could go wrong with that?**

Anthropic's "Zero Trust for AI Agents" guide names this risk memory-based privilege retention. It happens when AI agents cache credentials or keys for context reuse without proper memory segmentation.

Where that segmentation is missing, an attacker can prompt the agent to perform actions that the attacker's own credentials would never allow. The agent pulls cached secrets from a prior secure session and executes the request with them. The guide describes the effect as escalating privileges across session boundaries.